A solutions architect standing up a test server wants client apps to be able to ask it which version it speaks, which operations it supports and what they can search by.

The FHIR CapabilityStatement resource describes this, and according to the resource examples reference in the `fhir-developer` skill of Anthropic's experimental Claude for Healthcare plugin, it is returned by the `/metadata` endpoint. The sample uses `kind` `instance`, `fhirVersion` `4.0.1` and `format` `["json"]`. Its `rest` entry has `mode` `server` and lists Patient with five `interaction` codes and three `searchParam` entries: `name` as string, `identifier` as token and `birthdate` as date. The main parts, with other fields omitted:

```json
"kind": "instance",
"fhirVersion": "4.0.1",
"format": ["json"],
"rest": [{
  "mode": "server",
  "resource": [{
    "type": "Patient",
    "interaction": [{"code": "read"}, {"code": "create"}, {"code": "update"}, {"code": "delete"}, {"code": "search-type"}],
    "searchParam": [
      {"name": "name", "type": "string"},
      {"name": "identifier", "type": "token"},
      {"name": "birthdate", "type": "date"}
    ]
  }]
}]
```